**Knowing what to expect from a language model**

Kwame is a graduate student in economics who swings between trusting AI answers completely and dismissing them altogether. He realizes that he has no clear picture of how these systems work or where their abilities end, so his expectations are guesses.

AI capabilities and limitations, on Claude Academy, addresses that gap. It helps a learner build an accurate mental model of what large language models can and cannot do. It covers five topics: next-token prediction, knowledge, working memory, steerability, and context limits. Because it treats the limits as well as the strengths, it suits someone like Kwame who wants his expectations to rest on an accurate picture.

He will find AI capabilities and limitations in the "Build your AI fluency" part of the "Claude for personal use" collection, at https://academy.claude.com/collections/claude-for-you.